# Why an async conversation can't forget its tools

For async tools on the Claude Messages API, the conversation is the record. An application answers a slow custom tool call with a `tool_result` whose `status` is `"running"` and sends further results later. The API doesn't report which calls are running, and it learns a call's state only from what each request contains. That limits what an application may delete between requests.

Consider a video assistant whose `transcode` call has been running for ten minutes and has produced three progress updates. Removing the two older updates looks like an easy saving, but a running call must stay in `messages` along with all of its results. The `tool_use` block, the first running result and the three updates are all resent.

The tool's definition lasts longer still. Suppose the transcode finishes and the user moves on to subtitles. An application that builds `tools` per task might now omit `transcode`, and the request would come back with a 400 error. The definition is required in each later request of that conversation, and the end of the call doesn't lift the requirement.

Keeping the definition doesn't force the application to keep offering the tool. Two options exist, and both leave the definition in place:

- With mid-conversation tool changes, a beta feature, a `tool_removal` block withdraws the custom tool.
- On a model that lacks mid-conversation tool changes, the application replies to any further `transcode` call with a result whose `status` is `failed` and whose text says that the tool is no longer available.